**Priority of Claude Code managed settings sources**

Managed settings, which define organization policy for Claude Code, can come from four sources that Claude Code checks in priority order:

| Priority | Mechanism | Platforms |
| :- | :- | :- |
| Highest | Server-managed settings | All |
| High | plist / HKLM registry policy | macOS, Windows |
| Medium | File-based `managed-settings.json` | All |
| Lowest | Windows user registry (HKCU) | Windows only |

Server-managed settings arrive from the claude.ai admin console or, for gateway sign-ins, from a self-hosted Claude apps gateway.